**When a Security posture attestation ends without anyone clearing it**

An attestation in Security posture on Claude Platform is saved on a control's check result or value at that time. If the check result or the current value later differs from the one the attestation was saved on, the attestation ends automatically. The Compliance API Activity Feed records this as an `org_security_control_attestation_updated` activity whose `action` is `lapsed`.

The word suggests a calendar, but no date is involved. An attestation's end date is `review_date`, and a `lapsed` activity does not mean that this date passed. It reports a mismatch between the control as it stands and the control as it was attested.

A security information and event management (SIEM) system that stores these activities can surface them with Anthropic's sample rule, given here in no particular query language:

```
type == "org_security_control_attestation_updated"
AND action == "lapsed"
```

Whoever receives the alert should review the control that the activity names. The activity can come late, so the alert may trail the change that caused it.

Automatic endings also affect rules that have nothing to do with `lapsed` on their face. A lapsed attestation keeps its `status`. If someone earlier accepted the risk of not meeting a control, the later automatic activity still says `accepted_risk`, although nobody accepted anything at that point. A rule that tested `status == "accepted_risk"` alone would match it and report an acceptance that did not happen. The sample rules for `accepted_risk` and for `control_failed` (a control attested as Failed) both guard against this with the same clause:

```
AND actor.type != "system_actor"
```

With that line present, automatic changes stay out of those two rules, and the `lapsed` rule picks up the attestations that ended on their own.